**Our backend is Java, and I've been asked to export the people in our Anthropic org. Could someone show the shortest working shape?**

It takes two steps: build the params, then loop over an auto-pager. Members come from the Admin API, Anthropic's organization-management API, which the Java SDK exposes through method accessors starting at `client.beta().organization()`. Params are made with builders from `com.anthropic.models.beta.organization.*`, and for members the class is `UserListParams`.

```java
var params = UserListParams.builder().limit(10).build();

for (var user : client.beta().organization().users().list(params).autoPager()) { /* ... */ }
```

The `.autoPager()` call fetches later pages as the loop proceeds, so the body runs once for each member. Your export logic replaces the placeholder comment.